**The `agents` roster of a coordinator (Amazon Bedrock)**

`agents` lists the agents that a multiagent coordinator may spawn as session threads, in the beta Create Agent endpoint for Claude Managed Agents on Amazon Bedrock. It has 1 to 20 entries. An entry is an agent ID string (most recent version), a versioned `{"type":"agent","id","version"}` reference, or `{"type":"self"}` for recursive self-invocation, allowed at most once. Entries must reference distinct agents, and no two can name agents with the same name in any letter case. Referenced agents must exist, must not be archived, and must not have `multiagent` set themselves (depth limit 1).

```json
{"type": "coordinator", "agents": ["<agent ID>", {"type": "self"}]}
```